**Q: Beyond one basic memory store, how does the launch-your-agent skill handle fixed reference material, memory for each of my customers, and clutter building up over time?**

Anthropic's skill has a separate answer for each case in Claude Managed Agents. Reference material that the agent should always consult but never change goes in a second store set to `read_only`, which the skill calls "cheap insurance against prompt-injection poisoning". Per-customer memory in your product means one store per end user or customer, attached per session and paired with a vault (credential storage) per user. For memory that will get messy over time, the skill builds nothing in the first version. It adds a roadmap note for Dreams consolidation, which it lists as a research preview.